A platform lead at a retailer built an in-house alerts plugin and published it to the company's own plugin marketplace. She wants engineers to receive those alerts in Claude Code, and among the official chat plugins she wants only Telegram permitted.

Claude Code channels (research preview) are MCP servers that push events into running sessions. By default, any plugin on the Anthropic-maintained allowlist can register as one. Team, Enterprise, and Console admins can replace that list by setting `allowedChannelPlugins` in managed settings, to narrow the official plugins, approve channels from an internal marketplace, or both. The setting requires `channelsEnabled: true`.

```json
{
  "channelsEnabled": true,
  "allowedChannelPlugins": [
    { "marketplace": "claude-plugins-official", "plugin": "telegram" },
    { "marketplace": "acme-corp-plugins", "plugin": "internal-alerts" }
  ]
}
```

Because her list replaces Anthropic's, Discord and iMessage no longer register unless she adds them.